# Troubleshooting: a Claude Code cloud session can't reach a domain under the unified HIPAA configuration

**Symptom.** A Claude Code cloud session in **Default** or another personal environment (an Anthropic-hosted environment that belongs to one person) fails to reach a domain such as a package registry.

**Check whether the configuration applies.** Open the environment dialog for **Default** or another personal environment and select **Network access**. The unified HIPAA configuration is applied if the dialog shows this message:

```text
Your organization's policy sets which domains cloud sessions can reach.
```

**Cause.** With the configuration applied, an Owner of the organization has to allow the domain.

**What to send the Owner.** Give them the domain and the environment that your sessions run in. The environment matters because the procedure differs: personal environments get their domains from the **Allow network egress** settings at **Organization settings > Capabilities**, while shared environments don't receive those domains and are edited separately.

**What you do afterward in a personal environment.** Once the Owner has allowed the domain, open your environment's dialog and select **Limited** in the **Network access** selector, which stays active. Save, then start a new session. Choosing **Full** is not a workaround, because it can't be saved.

**If the unreachable host belongs to a network secret.** Outside this configuration, the hosts listed on an environment's network secrets are reachable at any access level, apart from the hosts that never get the secret. With the unified HIPAA configuration applied, listing the host on the secret isn't enough. An Owner still has to allow that host before sessions can reach it.